**Q: What can I actually configure inside a Claude Tag environment?**

An environment for Claude Tag (Claude in Slack) carries three things:

- **Setup script**: a Bash script whose installs are on disk before Claude starts work. Use it for tools such as a runtime or a database client.
- **Environment variables**: values every session should see, such as a deployment target or a feature flag, written as `KEY=value` pairs, one per line.
- **Network access level**: this controls web access that needs no credential.

The variables field might look like this:

```
DEPLOY_TARGET=staging
NEW_CHECKOUT=true
```

API keys, tokens, and other credentials don't belong in those variables. Put them in a connector, which holds the credentials Claude uses to reach a system.